One .xlsx file inside a ZIP archive, with every tab present but charts, conditional formatting, comments and some other things missing, is what Anthropic's Compliance API returns for a Claude Sheet's data. A hidden tab of dropdown options is added when the Sheet uses dropdowns. The file is called `01-<id>.xlsx` (the `<id>` part is opaque), and no `files.json` index accompanies it. To get it, call `GET /v1/compliance/apps/code/artifacts/{artifact_id}/content` with the mandatory `multi_file_format=zip` on an Artifact whose `artifact_type` is `claude_sheets`.